Step 3 of the cleanup after a Claude Enterprise MCP tunnel domain or ID correction happens on the wrong tunnel's page in claude.ai, and only when such a second tunnel was involved. An Owner revokes the tokens that the corrected install and its added hosts used there. The Owner also revokes the certificate authority (CA) that has this install's fingerprint, unless another install on the wrong tunnel prints the same fingerprint. Tokens that one of that tunnel's installs still uses are kept.